Whenever a build breaks, a continuous-integration helper on the Claude API begins identically: Claude requests the failing log, then the latest commit's diff. The application knew both were needed the moment the build failed.

Prefetching removes those round trips. When a task's first tool calls are predictable, the application runs them before the first model call and places the results in the first user turn, so Claude starts with the log and diff in hand.

The change has costs to measure. The prefetched material adds input tokens to the calls that remain, and the first call may now think before producing any output. Compare both the typical wait and the slow tail, meaning the longest-running tasks. If an engineer watches the screen for the first words of a diagnosis, check time to first visible output as well.